**My manager wants one number showing whether our fix for dropped thinking on Claude Haiku 5.5 worked. What should I report?**

Report how many conversations keep their reasoning. For each conversation, record whether it broke and at which turn.

The tempting alternative, requests that pass, is misleading. Claude Haiku 5.5 has preserved thinking, the Claude API check that requires a replayed `thinking` block's `signature` to match the conversation as sent. One edit to an earlier turn invalidates all the thinking after it, and a stale block fails anew on each later request that replays it. A single break can thus be counted many times in a per-request tally, which overstates the damage. The per-conversation count is the one that tells you whether the fix worked.